Messages API streaming carries no model restriction on Claude Platform: all Claude models support it. A request turns it on with `"stream": true`, and the response then arrives incrementally as server-sent events (SSE). The supported platforms are the Claude API, Amazon Bedrock, Claude Platform on AWS, Claude Models on Google Cloud (Anthropic managed), Claude Models on Google Cloud (Google managed) and Microsoft Foundry. Amazon Bedrock's `bedrock-runtime` endpoint also streams, but not as plain SSE. In the Python SDK, a stream looks like this:

```python
client = anthropic.Anthropic()

with client.messages.stream(
    max_tokens=1024,
    messages=[{"role": "user", "content": "Hello"}],
    model="claude-opus-5-6",
) as stream:
    for text in stream.text_stream:
        print(text, end="", flush=True)
```